**One read role for the whole Case bucket?**

*I was going to give triage and reviewers the same bucket-wide read access for Enterprise Frontier Safeguards on S3. Simpler, no?*

Simpler, but Anthropic recommends splitting access by prefix, so that the people who triage alerts don't see prompts and responses. In the Case bucket for Enterprise Frontier Safeguards (beta on Claude Platform), triage reads `review-cases/` and `review-notices/`, while reviewers also read `transcripts/flagged/`.

On Amazon S3, reading a prefix takes `s3:GetObject` on that prefix, `kms:Decrypt` on the bucket's key, and `s3:ListBucket` on the bucket. Limit `s3:ListBucket` to the prefix with an `s3:prefix` condition, because the rest of `transcripts/` can hold requests that don't lead to a Safety Case.